A privilege position gets rejected when opposing counsel reads the supporting citation and points out that it doesn't reach the contested element. Consider the two-part statement "the log must describe each document and withhold only materials prepared in anticipation of litigation": one authority cited for it has to cover both parts, or else the citation must be split or the statement narrowed. That reasoning and example come from the pinpoint-cite rule in privilege-log-review, a skill in the litigation-legal plugin of Anthropic's claude-for-legal repository.